Static and versioned are the two properties that define `agent_toolset_20260401` as a resource in Claude Managed Agents. Static means its tools are not modified in place. Versioned means that a change to the underlying tools results in a new toolset version. The `_20260401` ending of the name exists for this reason, and it lets a developer know exactly which tools an agent is getting.